**Claude used a simulator and never asked**

To avoid interruptions during a long refactor of his team's inventory app, Raj switched his session to Bypass permissions mode. Later he saw Claude tapping around a simulated iPad that he had never approved.

This can happen in Claude Code Desktop. In Bypass permissions mode, Claude might control an iOS simulator and take screenshots of it without asking first, and screenshots are sent to Anthropic. To have Claude ask before using a simulator he hasn't explicitly allowed, Raj switches to a permission mode such as **Manual**.

Simulator control comes with the iOS Simulator pane, a public beta on macOS. Pro, Max, Ultra, Team, and Enterprise plans have it, except Enterprise organizations with a HIPAA configuration enabled, and it's unavailable with a third-party provider.